Python 3.7 or later is the runtime requirement listed for running Anthropic's hookify plugin, which creates hooks that warn about or block unwanted behaviors using markdown rule files. No third-party packages have to be installed alongside it: the README states "No external dependencies (uses stdlib only)", meaning Python's standard library. The license that covers hookify is the MIT License.